**I've got a trivial rename to do in my Claude Code project. Must I change the project's model setting, run it, and change the setting back?**

No, leave the setting alone and ask for the model in the task itself. For example, send the rename along with "Do this task with a smaller model".

If the thread (the session Claude started for the task) is already running, switch it with that thread's own model picker. The **Threads** setting in **Project settings > General** is for the model and effort of new threads in general, so it's the wrong tool for a one-time exception. Projects are available in public beta on Pro, Max, Ultra, Team, and Enterprise plans.